**Claude Platform on AWS gives me a 403 `permission_error` mentioning `sts:TagGetWebIdentityToken`. If I add that one action, am I done?**

Grant both STS actions, even when the error names only one. The fix for a 403 `permission_error` that mentions `sts:GetWebIdentityToken` or `sts:TagGetWebIdentityToken` is to give the pair to the IAM principal identified in the error message, so read the message to see which principal that is. The full set of IAM actions needed to call the API on Claude Platform on AWS is:

- `aws-external-anthropic:CreateInference`, on your workspace
- `sts:GetWebIdentityToken`
- `sts:TagGetWebIdentityToken`

A principal that uses an API key needs `aws-external-anthropic:CallWithBearerToken` on top of these.